A company has just issued new guidance, and a banking associate must revise a valuation spreadsheet, explain the changes to a senior colleague and produce slides. She dreads retyping the numbers into a second program.

Claude for Microsoft 365 addresses this because context carries across the suite. According to Anthropic's guide "Claude for the financial industry," an analyst can update a financial model built in Excel, have it explained with cell-level citations, and turn it into a slide without leaving the app. A model built in Excel can also become a client email, and the analyst does not rebuild anything along the way.

The add-ins that put Claude in Outlook, Excel, PowerPoint and Word come from the Microsoft Marketplace. The guide's example request closely matches her task: "Update this DCF with the new guidance and turn it into a three-slide deck."